Being billed through Google Cloud doesn't mean that all data is processed there. With Claude Models on Google Cloud (Anthropic managed), Google Cloud handles access and billing, while certain supporting services, such as the trust and safety systems that Anthropic operates, process data elsewhere. To learn how data is retained, look at the data retention policy of the Claude API, because the same policy governs this offering, model-specific requirements included. The party acting as data processor is Anthropic.